**Q: I'm brand new to Nextflow and I'd like to try the RNA-seq pipeline before touching my real samples. Is there some kind of trial run, and how long should I expect to wait?**

There is a test command. The nextflow-development skill in Anthropic's Bio-Research plugin gives this one for nf-core/rnaseq version 3.22.2:

```bash
nextflow run nf-core/rnaseq -r 3.22.2 -profile test,docker --outdir test_rnaseq
```

It combines the `test` and `docker` profiles, fixes the version with `-r 3.22.2`, and names `test_rnaseq` as the output directory. The skill's reference page for the pipeline expects the run to take about 15 minutes and to create the quality-control report `multiqc/multiqc_report.html`.